**The `### Approved normalizations` list**

`### Approved normalizations` is a list in the plant's profile, maintained by the `data-consolidate` skill in Anthropic's Claude for Manufacturing plugin. A normalization is a rule that lets differently spelled keys match. Each rule the user approves is saved to the list with four details: the rule, both spellings, who said yes, and the date. Every later run applies the rules on that list and only those. The list is needed because an overnight run rebuilds the dataset, and without a record of approvals every night would re-propose the same fixes.